Two pages go to a company's management and ownership, while its history, its core technology and products, and its customers and distribution each receive two to three pages. These lengths govern the background material in an equity research initiation report. They come from "Company 101" (pages 8-19) of the report template that ships with the initiating-coverage skill, in the equity-research plugin of Anthropic's anthropics/financial-services repository on GitHub.